# Troubleshooting: Auto mode acts differently after Claude Desktop v6.6395.0

Auto mode is a permission mode in which a safety check decides on actions. Several changes in Claude Desktop v6.6395.0 (2026-11-17) touched it.

**A shell allow rule no longer has any effect in Code.**
Cause: Auto mode began ignoring some wildcard shell allow rules, for example rules that name no program and rules that start with `$HOME`. Placing the rule in managed settings doesn't exempt it. Those commands go to the safety check for a decision.

**Auto mode judges some actions differently (third-party deployments).**
Cause: an `environment` list under `autoMode` in Claude Code's `managed-settings.json` started replacing the built-in entries, matching what it does in a terminal.
Fix: add `"$defaults"` to the list, next to your own entries, to keep the built-in ones.

```json
{
  "autoMode": {
    "environment": ["$defaults"]
  }
}
```

**People hit the token limit earlier (third-party deployments).**
Cause: the limit set with `inferenceMaxTokensPerWindow` began counting Auto mode's built-in safety check and requests that were stopped. The figures in Settings > Usage count them too. The effect is strongest in Auto mode.

**A task on a Linux SSH host resumed while nobody was present (third-party deployments).**
Cause: the release added an automatic restart. When the app closes in a crash, an update or similar and Claude Code ends mid-task, the app restarts it the next time it reaches the host. The task continues in whichever permission mode was saved, Auto mode included, with nobody at the computer. Quitting the app normally prevents the restart.